Utilization analysis, identified bottlenecks and headcount recommendations are what an ops team gets from the capacity planning workflow in Anthropic's Operations plugin. Two kinds of input are accepted: uploaded team data, or the user's own description of their resources. The planning rests on workload analysis, headcount modeling and utilization forecasting. In the plugin, published in anthropics/knowledge-work-plugins on GitHub, this workflow is invoked with the slash command `/capacity-plan`.